**Q: I assumed each MCP tool gets its own `websiteUrl` under SEP-973, same as icons. Right?**

No, the two fields have different reach. In the Model Context Protocol proposal SEP-973 (created 2025-07-15, Final), the `Tool`, `Resource` and `Prompt` interfaces each gain a single optional field:

```typescript
icons?: Icon[];
```

`Icon` is the type SEP-973 defines for an image reference. The `websiteUrl` field is added only to the `Implementation` object, which describes the MCP implementation as a whole and also receives `icons`. An individual tool, resource or prompt can therefore have its own pictures, while the website link belongs to the implementation. Because SEP-973 is a historical record of the accepted design, the current MCP specification governs present requirements.